**Q: Here's a puzzle from our CI. Every case in our Claude Code plugin eval passed, but the job still failed with a warning about runs ending on an API error. How can both be true?**

Baseline runs can explain it. By default `claude plugin eval` runs each case with your plugin and also without it, and the runs without it form the no-plugin baseline. The count in the warning "ended on an API error and scored 0 without grading" includes those baseline runs.

Baseline scores never decide whether a case passes. A baseline run that ends on an API error still makes the command exit non-zero, though, so all cases can pass while the command fails. Under `--json`, check `cases[].arms.without[].error` for the cause, resolve it, and run the suite again.